**An empty registry entry is not proof of absence**

Trial results can appear in a paper or abstract while the ClinicalTrials.gov record shows none, and this happens often, according to Anthropic's asset-comps skill. Declaring results not public therefore calls for three more places to be searched first: PubMed, conference abstracts and sponsor press releases. Claude is given this instruction in the Research phase of asset-comps, which lives in the anthropics/life-sciences GitHub repository.